A product manager at a furniture company ran a name check with Claude and wondered whether, as someone who isn't a lawyer, she would get only a short summary and a referral while the detail was held back.

She gets both documents. The `clearance` skill (`/ip-legal:clearance`) in Anthropic's claude-for-legal ip-legal plugin performs a first-pass trademark triage, and its non-lawyer gate applies when the Role is Non-lawyer. That gate adds a warning and a 1-page brief for an attorney, and then instructs Claude: "Deliver the full triage memo alongside the brief. Do not withhold the analysis." She therefore sees the complete memo, including knockout issues, similar marks and the confusion-factor flags. It remains a research triage, not legal advice, and a registered trademark attorney still needs to evaluate before she adopts, files or invests in the mark.